Rashid looks after the websites of a dental practice, a yoga teacher and his cousin's bike shop, all on Wix. Reading help articles is not what he is after. He wants to know whether an add-on for Claude includes anything that works with the sites themselves.

The Wix connector for Claude includes three site tools among its 12: `ListWixSites`, `ManageWixSite` and `CallWixSiteAPI`. As their names indicate, the first lists Wix sites, the second manages a site, and the third calls the Wix site API. They sit alongside seven tools for searching and reading Wix documentation, plus `WixREADME` and `SupportAndFeedback`. The connector's Claude marketplace listing says a user can update content and forms and schedule appointments by asking the chat. Rashid can add the connector through the "Add to Claude" option on that listing.